**Placing alternatives, optimization advice, and links in a cookbook**

Links to relevant docs, papers, or deeper explanations have a designated home in a Claude cookbook notebook: an optional part titled Further Reading. Optimization considerations go in another optional part, Performance Notes, and alternative approaches or extensions go in one called Variations. These titles and their scopes are set out by cookbook-audit, the notebook-auditing skill kept in the anthropics/claude-cookbooks repository on GitHub.